**Two engineers discuss lowering effort halfway through a Claude Fable 5.1 session**

Priya wanted the remaining turns of a long Messages API conversation to run at `low` effort, the setting that trades some intelligence for cost. Her plan was to change the top-level effort on the next request.

Tomas pointed to Anthropic's October 20, 2026 measurement on a cached conversation of about 101,000 tokens, with the 5-minute cache, automatic caching, and a breakpoint on a 20,000-token system prompt. On Claude Fable 5.1, Claude Opus 5.5, Claude Sonnet 5.5, and Claude Haiku 5.5, a top-level change salvaged only the system prompt from the cache and wrote the remaining 81,000 tokens anew. A per-message change behaved like an unchanged request: 101,000 tokens read, none written.

"What is that in dollars?" Priya asked. For the prompt side of one request at list prices, Claude Fable 5.1 cost $1.02 top-level against $0.025 per-message, Claude Opus 5.5 cost $0.41 against $0.020, and Claude Sonnet 5.5 cost $0.20 against $0.010. A system prompt edit was costlier still, at $1.26, $0.50, and $0.25, while a mid-conversation system message cost $0.026, $0.020, and $0.010.

Priya's last worry was the beta header that a first per-message effort change may send, since earlier requests had none. Tomas cited the October 21, 2026 follow-up, which used one-word replies, 5,000-token conversations on all four models, and 100,000-token conversations on every model except Claude Fable 5.1. All 54 requests that introduced a beta header mid-conversation read everything the prior request had cached, and so did all 15 system messages sent with no beta header. Her long Claude Fable 5.1 case was covered only at the 5,000-token size.